**Q: I'm new to Anthropic's productivity plugin. If I just say "remind me to send Todd the notes", what is Claude meant to do with that?**

The plugin's task-management skill treats "remind me to" the same way as "add a task". It tells Claude to add an item to the Active section of `TASKS.md`, the shared task file in your current working directory, using the `- [ ] **Task**` format. Context such as who the task is for and the due date is included if you provide it. Your request names a person but no deadline, so the entry could look like this:

```markdown
- [ ] **Send the notes** - for Todd
```